**The `thinking-binding-controls-2026-08-01` beta header**

`thinking-binding-controls-2026-08-01` is a Claude API beta header that lets accounts created before August 31, 2026 opt in to prefix binding, the check that a Claude Sonnet 5.5 thinking block still matches the system prompt, `tools` array and earlier messages behind it. Opting in takes two pieces: the header, plus `thinking.block_binding.prefix_mismatch_behavior` set to `"error"` (reject the request) or `"drop_block"` (discard the stale block). In the Python SDK, these values are passed as the `betas` and `thinking` arguments of `client.beta.messages.create`:

```python
betas = ["thinking-binding-controls-2026-08-01"]
strict_thinking = {
    "type": "adaptive",
    "display": "summarized",
    "block_binding": {"prefix_mismatch_behavior": "error"},
}
```